**Given a workspace override for Claude Opus 4.x, how do I tell which organization-level rate limit entry it belongs to?**

The Rate Limits API examples show two links. First, the workspace entry's `rate_limit_id` has the same value as the organization entry's `id`; for the "Claude Opus 4.x" group, both are `rlt_016qriyigbdebqkzhMujdHkX`. Second, both entries carry the same `group.id`, here `rlg_01Kd5wMv8nSq2LcXy6tRfJ4b`.

The two identifiers have different reach. An organization entry's own `id` differs for each organization, so it only helps within one. The `id` inside `group` is the same in every organization and on every workspace override, and it never changes, which makes it the key for matching across organizations or against your own catalog. Avoid matching on `display_name`, since that label might change.